**Q: Which file types can the Box Agent produce? One format per chat?**

The Box Agent, Box's AI agent, creates PowerPoint, Excel, Word and PDF files with Claude, and Box doesn't need a separate code-execution environment to make that work. A conversation isn't limited to one format. According to Anthropic's Box case study, the agent generates multiple document formats from a single conversation, so the same source material can come back as a slide, a spreadsheet or a written brief. The generation comes from Anthropic's Skills API, which Box chose over building document generation in-house.